**Is the `Fallbacks` parameter available on every platform?**

*We run Claude Fable 5.2 with server-side refusal fallbacks on the Claude API and are about to move the Go service to another platform. I'm assuming the same request carries over unchanged?*

That depends on the destination. Server-side refusal fallbacks, the beta feature in which the `Fallbacks` parameter has another model re-serve a policy decline within the same call, are documented for two places only: the Claude API and Claude Models on Google Cloud (Anthropic managed).

Anywhere else, use the Anthropic Go SDK's client-side refusal fallback middleware. It lives in `lib/betafallback` and is registered with `option.WithMiddleware(betafallback.BetaRefusalFallbackMiddleware(...))`. If your client takes a `bedrock.With...` or `vertex.With...` option, pass the middleware to `anthropic.NewClient` ahead of that option.